**Get Token Usage By Dimension on Claude Platform on AWS**

On Claude Platform on AWS, the beta Get Token Usage By Dimension endpoint is served at `https://aws-external-anthropic.$AWS_REGION.api.aws/v1/organizations/analytics/usage`. Requests are signed with AWS SigV4 rather than carrying a Bearer API key: curl receives the signing scope through `--aws-sigv4`, the access key pair through `--user`, and the session token in the `x-amz-security-token` header.

```bash
curl -G https://aws-external-anthropic.$AWS_REGION.api.aws/v1/organizations/analytics/usage \
    -H 'anthropic-version: 2026-10-21' \
    -H 'anthropic-beta: analytics-usage-cost-2026-08-24' \
    --aws-sigv4 "aws:amz:$AWS_REGION:aws-external-anthropic" \
    --user "$AWS_ACCESS_KEY_ID:$AWS_SECRET_ACCESS_KEY" \
    -H "x-amz-security-token: $AWS_SESSION_TOKEN" \
    -H "anthropic-workspace-id: $ANTHROPIC_AWS_WORKSPACE_ID" \
    -d 'starting_at=2026-09-01T00:00:00Z'
```